**If I remove a folder from my Code tab session in Claude Desktop, Claude is locked out of it, correct? And how do I remove it?**

On Claude Desktop v18.57950.1 or later, open the session details panel, right-click the added folder's name in the **Environment** card, and select **Remove folder**.

Removal doesn't guarantee a lockout, though. Claude can still reach a folder that you removed, or one you never added, by other routes. Examples include a parent folder that is part of the session, the `permissions.additionalDirectories` setting, and running in Auto or Bypass permissions mode. If you want Claude to stay out of the folder, check those routes as well.